Saved logins in a person's everyday browser aren't visible to Claude when it browses in the side panel of a Claude Cowork task in Claude Desktop. They become visible only if the person decides to import them, a choice made one site at a time. The reason is that the panel holds a browser of its own, kept apart from the one the person normally uses: the Cowork built-in browser.